Counting how many people wrote in requires more than a raw Gmail thread count, which must never be offered as inquiry volume. A skill should strip out storefront and processor senders, then bulk and transactional ones marked by patterns like `no-reply`, `noreply`, `notifications@`, `store+`, `learn@` and `ads-`. When no thread is left, zero is the honest answer and is stated plainly. The rule belongs to the Gmail inbox traps guide in Anthropic's Small Business plugin.